`WorkspacePolicyViolationErrorDetails` is the `details` object of the Claude API Workspaces error `workspace_policy_violation`, which is returned when a request breaks the organization's Workspace Policy. It holds two members: `error_code`, set to `"workspace_policy_violation"`, and `field`, of type `WorkspacePolicyField`. The `field` member names the request field that the broken rule applies to. `WorkspacePolicyField` is defined with the value `"external_key_id"`, but other values may be returned.

```json
{
  "error_code": "workspace_policy_violation",
  "field": "external_key_id"
}
```